**Claude Code's artifact error ends with "Claude needs to work from that newer version first," and Claude just stopped. What do I tell it?**

Ask Claude to fetch the artifact's current version, merge its changes into it, and publish again. This ending appears on both forms of the repeated-publish message:

```text
Not published: Claude sent the same content again after a newer version of the artifact turned it away. Claude needs to work from that newer version first.
Not published: Claude sent its changes again over the same file after a newer version of the artifact turned them away. Claude needs to work from that newer version first.
```

The prompt is needed only when Claude halts at the message without publishing.